**How Section 10 of Anthropic's Privacy Policy changed from 2024 to 2025**

Section 10 of Anthropic's Privacy Policy covers the legal bases for processing. Four rounds of changes between December 2024 and October 2025 touched it, and they differed in kind.

The earliest took effect on December 17, 2024. Anthropic clarified potential areas of ambiguity in the earlier wording of Section 10, and it reorganized some other parts of the policy to make them easier to read. Anthropic described the clarifications as non-substantive: they better described existing practices and did not stem from any change in its data processing activities. The reorganization likewise left the substance of the disclosures unchanged.

On May 1, 2025, Section 10 gained a reference to the Development Partner Program. That reference was the only change that Anthropic summarized for that date.

The third round was announced for September 28, 2025. It added a category named "Technical Information" to Section 10, and that category includes device location. Anthropic explained that when a user chooses to share their location with Claude, it would use that information to help pull relevant information for the query. Its example was restaurant recommendations for a particular city.

The fourth round, effective October 8, 2025, made two minor updates. It clarified the Section 10 language on how Anthropic communicates with users and promotes its Services. It also moved the effective date of the previous set of changes from September 28 to October 8, 2025. Because the "Technical Information" addition belonged to that previous set, along with the changes on model training and data retention, its effective date became October 8, 2025.